**How to create a Cloud KMS key for Anthropic CMEK in the Google Cloud console**

These steps produce a customer-managed encryption key (CMEK) in Google Cloud KMS for use with Claude Platform, Claude Enterprise, or Claude Models on Google Cloud (Anthropic managed).

1. Copy your Anthropic organization ID. It is the UUID with the `org_` prefix left off. In the Claude Console it is on the Organization settings page. In claude.ai it is on the **Organization and access** page under **Organization settings**. The steps below write it as `<ORGANIZATION_UUID>`, and it goes into the label in lowercase.
2. Go to the **Key management** page in the Google Cloud console, then open a key ring or create one. Every Cloud KMS location is allowed, and `us-east5` or `us-central1` gives the lowest latency.
3. Click **Create key**, name the key, and choose these options:
   * **Protection level:** HSM, which Anthropic strongly recommends
   * **Key material:** Generated key
   * **Purpose:** Symmetric encrypt/decrypt
   * **Algorithm:** Google symmetric key
4. Click **Additional settings**, then **Add label**. Set **Key 1** to `anthropic-org-<ORGANIZATION_UUID>` and **Value 1** to `true`. This organization label is required.
5. Click **Create**.
6. After granting Anthropic's service account access to the key, return to the key ring details page, open the key's **Actions** menu, and click **Copy resource name**.

The copied value is the full resource name, which the person who adds the key in Claude will need. It has this shape:

```text
projects/<your-project-id>/locations/<region>/keyRings/<your-keyring-name>/cryptoKeys/<your-key-name>
```

If you plan to reuse a key that exists already, add the organization label to it before anything else.